**A complete `claude://code/new` SSH link**

This Claude Desktop SSH link uses every parameter that such a link accepts:

```text
claude://code/new?ssh_host=build.example.com&ssh_port=2222&ssh_folder=/srv/payments&q=Investigate%20the%20failed%20deploy
```

Here `ssh_host` names the host `build.example.com`, `ssh_port` sets port 2222, and `ssh_folder` points at `/srv/payments` on the remote machine. The `q` value is the URL-encoded prompt "Investigate the failed deploy". In Claude Desktop v2.110.0 or later, the link opens the page for starting a new Claude Code session on that host, with the prompt filled in but not sent.